**Q: My call to the Zoom MCP server failed. Where can these errors come from, so I know what I'm debugging?**

The zoom-mcp skill in the Zoom plugin for Claude describes two layers at which failures can happen.

The first is the Model Context Protocol (MCP) layer itself, for which the skill lists the error codes `-32001`, `-32602` and `-32603`. The second is underlying Zoom API-style failures concerning permissions or resources, which are surfaced through the MCP response.

An error that reaches you in an MCP response is therefore not always a protocol problem; it may be a Zoom permission or resource failure passed along. The skill's `references/error-codes.md` file is its pointer for more on error codes.